One answer in the application deserves a check before it is given, since revising it afterward may mean filing a request with support. It concerns how a cloud account is used, either internally or for customers. Anthropic's Verification Portal can ask for it at the moment an applicant links that account, during the application that a company using Claude in a vendor's product opens from the vendor's link for the beta program Enterprise Frontier Safeguards.